**Auto mode and stopping programs**

Auto mode in Claude Code was changed in version 2.1.341, released December 9, 2026, to give Claude an instruction about stopping programs: it is told to stop only the programs that it started. The exception is an explicit request. When the user asks Claude to stop some other program, the instruction doesn't stand in the way.